An employee who wants to show a Claude chat to an outside contractor may discover that only coworkers in the same organization can receive it. That is the default behavior on Claude's Team and Enterprise plans, where public chat sharing is unavailable. The route to an outside viewer runs through an admin, who can allow users to invite specific people who aren't members of the organization.